**The `PermissionRequest` hook event in Claude Code**

`PermissionRequest` is a Claude Code hook event that runs when Claude Code is about to ask you for permission to use a tool. Its matcher filters on tool name and takes the same values as the `PreToolUse` event. Through PermissionRequest decision control, the hook can allow or deny on the user's behalf by returning a `decision` object:

```json
{
  "hookSpecificOutput": {
    "hookEventName": "PermissionRequest",
    "decision": {
      "behavior": "allow"
    }
  }
}
```